**Q: So I got Claude reading my Gmail last week and I love it. Now I'm wondering about the other tools I use all day. Is email a special case, or can Claude hook into other services the same way?**

Email isn't a special case. Gmail is one connector, meaning a link between Claude and an outside service, and other services have connectors too. To add one, open the Connectors directory in claude.ai at https://claude.ai/customize/connectors, look for a connector for the service you want, and connect it.

This is the same directory where Gmail is found. The Claude apps documentation has a guide titled "Add a connector from the directory" that covers finding a connector for another service and connecting it.